For messaging, Anthropic's Legal Productivity Plugin in the knowledge-work-plugins repository comes with a Slack MCP server, and its CONNECTORS.md names Microsoft Teams as the alternative. Because the plugin describes workflows by category instead of by product, its files refer to either tool through one placeholder. That placeholder, covering the chat category, is `~~chat`.